A solo developer is prototyping a flashcard app and tests everything in the iOS Simulator. She needs a quick way to reach Claude today and is tempted to leave the same setup in the App Store build. Claude for Foundation Models, the beta Swift package for Apple's Foundation Models framework (OS 27 betas, Xcode 27 beta), offers `.apiKey` for the first need only:

```swift
ClaudeLanguageModel(name: .sonnet5, auth: .apiKey("YOUR_API_KEY"))
```

The value is a Developer API key scoped to one workspace, obtained from the Claude Console. It suits the Simulator, where App Attest can't run.

Shipping it would be a mistake. A key inside a released app can be extracted by anyone, who could then send requests billed to her account. Before release she switches to App Attest (`.appAttest`), which ships without a back end, or to a proxy (`.proxied`) on her own server.